**Q: Kustomize shop. Half the repair steps for Claude Enterprise MCP tunnels list nothing for us. Are we unsupported?**

A: No. Installs that use `kubectl apply`, which includes Kustomize, follow the Helm instructions wherever their tool has none of its own. Argo CD installs do the same.

A few other defaults hold throughout the repair procedures unless a step says otherwise:

- Helm commands use `values.yaml` and the name `mcp-tunnel`.
- Docker Compose commands run in the install's deployment directory.
- An install with another install name uses that name in place of `mcp-tunnel` in each step and command, including steps on linked pages.

So if your install is named something else, substitute that name in the Helm commands as you borrow them.